Kwame, a self-employed bookkeeper, looks at every commitment in terms of money in and money out. Before offering to host Claude meetups with Anthropic's backing, he wants to know whether he would be paid and whether the support would be billed to him.

The answer to both is no. The Claude Community Ambassadors program, through which Anthropic supports people who lead the Claude community in their city, doesn't include direct payment. Its benefits include event sponsorship, API credits, networking, swag and recognition. On the cost side, Anthropic says that event sponsorship, API credits, swag, resources and more are all provided at no cost to the Ambassador. Kwame should therefore plan on receiving support for his events and demos free of charge, and on the program paying him no income.